**Which memory store problems surface in the session itself, and which ones do I have to dig out elsewhere? We run our own workers.**

For self-hosted workers in Claude Managed Agents (beta), it depends on which of three kinds of failure occurred.

- **Mount failure:** the worker logs it and fails the work item. The session emits no error event and stays idle.
- **Sync failure:** the worker logs it and does not report it to the session.
- **Refused write to a read-only store:** the agent receives a tool error.

Only the third kind reaches the agent. Mount and sync failures have to be found in the worker's log, so a session that shows no errors does not prove that its memory store mounted or synced.